**Q: Python dev here, and I already know `messages.create`. What does the call look like when it goes through Claude Platform on AWS?**

It looks familiar. You use the `AnthropicAWS` client (in beta, installed with `pip install -U "anthropic[aws]"`) and call `messages.create` as usual:

```python
from anthropic import AnthropicAWS

client = AnthropicAWS()

message = client.messages.create(
    model="claude-opus-5-6",
    max_tokens=1024,
    messages=[{"role": "user", "content": "Hello!"}],
)
print(message)
```

The client takes the region and workspace from `AWS_REGION` and `ANTHROPIC_AWS_WORKSPACE_ID`.

Check one thing first if your organization has a Zero Data Retention (ZDR) arrangement: confirm that it applies to Claude Opus 5.6 before you call that model. Claude Opus 5.6 is a Covered Model, which requires 30-day data retention unless your organization qualifies to use it under ZDR.